# How to cancel an organization's Claude Team plan subscription

The Claude Team plan is a subscription held by an organization, so it is canceled in the organization's settings by someone with the right role.

## Before starting

Check the role of the person who will cancel. Canceling a Team plan is a task for an Owner or the Primary Owner of the organization. A team member who holds neither role needs to pass the request to someone who does.

## Steps

1. Have an Owner or Primary Owner handle the cancellation.
2. Open **Organization settings**.
3. Go to **Billing**. The full path is Organization settings > Billing.
4. Cancel the Team plan subscription from there.

## What the cancellation changes

Cancellation has one effect on payment and another on access.

- **Payment:** the organization will not be charged for the next billing cycle.
- **Access:** the team keeps using Claude until the current billing cycle ends.

An Owner therefore does not have to wait for the final day of the cycle in order to preserve the team's access. Suppose a design studio decides partway through a cycle that it will not continue with the Team plan. Its Primary Owner cancels under Organization settings > Billing that same afternoon. The studio's members go on working with Claude for the remainder of the cycle, and the studio is not billed for the cycle that would have followed.